Granting Claude in Slack a whole GitHub organization's reachable repositories, present and future, takes one entry in a Claude Tag Bundle. Coverage follows Claude's GitHub App: whatever it reaches in that organization, now or later, is included. Naming a repository, as in `acme/api`, grants just that one. The organization-wide form in the beta Claude Tag API (Claude Enterprise organizations only) is `owner/*`, for instance `acme-labs/*`.